**I rewrote the instruction file for my Claude agent. How can an eval tell me whether the writing itself is any good, separate from whether the agent ever opens it?**

Have the eval runner append the file directly into the system prompt. With that wiring the content always reaches the model, so the score isolates one question: is the content good?

The alternative is loading the file through the app's real skill-discovery path, the mechanism by which the agent finds skills. That is also valid, but it tests whether the model finds and uses the file as well, which is the factor you want to exclude. When you iterate with `/claude-api hillclimb`, confirm the wiring up front and make sure the runner matches it.